A TypeScript agent meant to fill in pet-adoption forms with `claude-opus-5-5` can open pages but never enters text or clicks, though its author wrote code for both. He named the text-entry action `type`, and he defined the click action as an arrow function assigned to a class field.

Both choices break rules that apply only to TypeScript drivers for the SDK browser toolset class, which is in beta. A driver is a subclass of `BetaAbstractBrowserToolset20260801`, and its members are the browser actions it overrides.

First, the `type` member has to be spelled `type_` in TypeScript. Second, members have to be ordinary class methods. The SDK finds members on the prototype, which rules out arrow-function fields. A member that isn't implemented is sent to the API as disabled. Renaming the first member and rewriting the second as a method fixes both.